**`claude_tag_user_id`**

`claude_tag_user_id` names the Slack member to whom Claude Tag (Claude in Slack) usage is attributed in `GET /v1/organizations/analytics/user_cost_report`, a legacy Claude Enterprise endpoint. The value is a Slack user ID such as `U0123ABCDEF`, not a claude.ai user ID, and it appears only with `group_by[]=claude_tag_user_id`. It is null for usage that is not Claude Tag and for Claude Tag usage with no single user, such as `monitoring` and `proactive` usage that Claude initiated. Per-user rows can therefore sum to less than the Claude Tag total.